Understanding how a brand appears in AI search, and then being able to improve that appearance, is the purpose stated for one plugin in the Claude Marketplace. The listing aims this at teams and pairs insight with action: see the brand's current showing, then make improvements. The plugin that makes this claim is Notra.